Suppose you want the Security posture activities that you pull from the Anthropic Compliance API to be kept in an open format for security events. The conversion belongs in the pipeline that you run, once an activity has been read and before it reaches storage. Activity fields are given schema attributes, such as `id` going to `metadata.uid`, and an activity type is given an event class. The format is the Open Cybersecurity Schema Framework, or OCSF, and Anthropic publishes the mapping to its 1.6.0 version.